**Installing related pieces together**

An IT administrator wrote instructions that tell Claude which project new issues go in and which labels to use in the issue tracker. New hires install the instructions, forget the tracker connection, and then wonder why nothing gets filed.

The instructions are a custom skill, a folder with a `SKILL.md` file. Live data from another service comes from an MCP connector: a skill can tell Claude how to use a connector, but it can't reach the service itself.

When a skill and the connector it uses should be installed together, the answer is to build a plugin that contains them. The same applies to several skills that belong together. Packaged as a plugin, the skill can be installed by other people. If the administrator submits the plugin to the directory, Anthropic checks it before it's listed.